According to its theme file, Forest Canopy is best used for five kinds of material: environmental presentations, sustainability reports, outdoor brands, wellness content and organic products. The theme belongs to the theme-factory skill in Anthropic's anthropics/skills GitHub repository, and the list appears under the heading "Best Used For" in `skills/theme-factory/themes/forest-canopy.md`.